**Preventing an outage caused by a stale certificate copy**

Tunnel requests start to fail once the server certificate copied to an added Docker Compose host runs out. In a Claude Enterprise MCP tunnel with, for example, one first host and two added hosts, there are three places where that certificate is stored. Monitoring only the first host would miss the other two. Set an alert on the certificate expiry date of all three.